A configuration value reading `global.anthropic.claude-sonnet-5-6` points to one platform: Amazon Bedrock (bedrock-runtime), where that string names Claude Sonnet 5.6. It is easy to assume that Claude Platform on AWS shares the prefixed form, but it does not. There the plain `claude-sonnet-5-6` applies, just as it does on the Claude API, on Microsoft Foundry, and on both the Google managed and Anthropic managed variants of Claude Models on Google Cloud.